**Q: Our Owner handed me a setup token for the MCP tunnel in Claude Enterprise. How do I use it with Docker Compose to get certificates?**

Run the stack's setup component from the deployment directory and paste the token at the prompt. The token lets setup add a certificate authority (CA) to the tunnel through the tunnel certificate API, which is in beta.

```bash
(
  printf 'Setup token: '; read -rs API_TOKEN; echo
  export API_TOKEN
  docker compose run --rm -T -e API_TOKEN setup </dev/null
)
```

These lines read the token into `API_TOKEN`, export it, and pass it to the `setup` service. Setup writes its CA and the proxy's server certificate to `data/`. If it finds a CA there already, it keeps that CA.